**Q: I set `heartbeatMs` to 15000 in my MCP `events/stream` request. That locks in 15-second heartbeats, doesn't it?**

It's only a suggestion. Under the MCP Events extension (SEP-3415, created 2026-10-05), a client MAY propose an interval in milliseconds through `heartbeatMs` in the `events/stream` params, but the authoritative value is the `heartbeatMs` the server grants on every `notifications/events/active` message. The server honors your number within its own bounds, such as its CPU budget for idle streams or its load balancer's idle timeout, and clamps it otherwise.

If you leave the parameter out, the server picks, and 30 seconds is the recommended default. Heartbeats also aren't on a fixed clock: the server sends one whenever `heartbeatMs` elapses with no other message on the stream. Base your timers on the granted value.